**Q: I assumed the per-turn span from Claude for Excel was just metadata. Does it hold what people actually type?**

It does. On `agent.query`, the root span that the Claude for M365 add-in sends to a custom OpenTelemetry collector for each user turn, two attributes carry user-generated content. `user.message` is the user's prompt, and `document.url` is the URL of the open Office document.

The prompt is truncated to the attribute size cap, which is 4,000 characters by default and adjustable with `otlp_attr_max_chars`; a cut value ends in `…[truncated]`. `user.message_chars` records the prompt's length before truncation. When an administrator-managed settings document delivers the collector, as with Claude for Government, only the content categories the administrator selected are included.